A backend engineer has heard that Claude Code can have Claude write small programs to drive its tools, and she wants to try it. Her company's administrator, meanwhile, wants to know whether he can switch the feature off for everyone.

Both are asking about Code Mode, which Claude Code added in version 2.1.323. In Code Mode, Claude writes JavaScript to call its tools. The feature is experimental and opt-in, so it stays off until someone turns it on. One documentation page serves both people: https://code.claude.com/docs/en/code-mode explains how to turn Code Mode on, and it also explains how to turn it off for an organization. The engineer goes there for the setup steps, and the administrator goes there for the organization-wide off switch.